A slide made with Anthropic's Market Researcher agent plugin is meant to open with an insight and end with a dated citation. Its headline states what the analysis shows instead of naming the topic, the main content follows in the middle, and the bottom line takes the form "Source: [Citation] ([Date])". These three parts make up the Slide Structure template, which the competitive-analysis skill keeps in `references/schemas.md` in the anthropics/financial-services GitHub repository.